Claude Tag (Claude working in Slack channels) leaves records in several places that can be reviewed. Memory files exist for each workspace and channel, and an Owner can open, edit, or delete them. The Activity page lists scheduled work. Actions in connected tools land in those tools' own logs under Claude Tag's service accounts, except that work done with a member's personal connectors is recorded under that member's name.